**`TextBlockParam` as the system prompt block (Claude API, C# SDK)**

`TextBlockParam` is the regular text block type, and it also serves as the block type for system prompts. No separate `SystemTextBlockParam` exists in the SDK, so code should not reference that name. The blocks have to be placed in a concrete `List<TextBlockParam>`: the implicit conversion to `MessageCreateParamsSystem`, the union behind the `System` property, works from that exact type, and an array literal does not convert.

```csharp
System = new List<TextBlockParam> {
    new() { Text = "You answer questions about our product catalog." },
},
```